**I assumed the whole `SKILL.md` file gets pasted into Claude's system prompt when an Agent Skill is installed. Is that how the instructions reach it?**

That isn't the mechanism. At startup, the system prompt carries only the Skill's `name` and `description`. The body of `SKILL.md` stays on the filesystem until a request matches that description. Claude then reads the file using bash, and that read is the moment the instructions enter the context window. With a custom Skill called `pdf-processing`, a request to extract text from a PDF leads Claude to run:

```bash
cat pdf-processing/SKILL.md
```

Before a matching request arrives, none of the body occupies context.